**SSH sessions in Claude Desktop**

An SSH session is a Claude Desktop session in which Claude Code runs on a remote machine instead of on your own computer. The remote machine can be a dev box or a cloud VM, for example. You keep working in the Claude Desktop app on your computer while Claude Code executes on the other end. SSH sessions serve two purposes: working with code that lives on the remote machine, and leaving a task running there after you close your laptop.